A call center supervisor is writing a handbook for escalations. She needs to know how many colleagues can join one customer's shared browsing session and what happens when the customer walks away from the computer. The co-browsing guide in the partner-built Zoom plugin (anthropics/knowledge-work-plugins) lists four session limits for Zoom Cobrowse among its security considerations.

A customer session holds at most 5 agents. Tokens expire after 2 hours, which matches the guide's authentication server, where the expiry is computed as `iat + 60 * 60 * 2`. A session ends automatically after 10 minutes of inactivity. HTTPS is required for all connections.

For the handbook, this means an escalation can add specialists until five agents are present, and a session left inactive for 10 minutes will have ended by the time the customer returns.